**Size check on a half-finished answer: is the cut-off part included?**

*First week with the Claude API. A long answer paused partway through a block under Resumable Messages, and I'd like a token count for the continuation. I figured the counter would reject `resumption`, or at least ignore the unfinished piece.*

Neither happens. Resumable Messages is the beta feature (header `resumption-2026-10-08`) that lets a paused turn continue from a resumption token, and the token counting endpoint accepts its `resumption` parameter. The number you get back includes the incomplete block, meaning the one Claude was still writing when the turn paused. Counting doesn't consume the token, so the same value still works on the real resuming request. One limit applies: the SDK's automatic resuming doesn't cover token counting calls.